# Attach, Get and Detach Compared: Claude Tag Bundle Targets

A Bundle Target, in Anthropic's beta Organization API for Claude Tag, records that a Bundle (a set of instructions, Plugins, repositories, credentials and domains) is attached to a Slack channel or a Slack workspace. Three endpoints create, read and remove one, and each treats repeats and bad input in its own way.

| Operation | Request | Edge case | Result |
|---|---|---|---|
| Attach Bundle | `POST /v1/organizations/claude_tag/bundles/{bundle_id}/targets` | Bundle already attached there | The existing Bundle Target |
| Attach Bundle | same | Group direct message | 400 |
| Get Bundle Target | `GET /v1/organizations/claude_tag/bundles/{bundle_id}/targets/{target_id}` | Target belongs to another Bundle | 404 |
| Get Bundle Target | same | Target was detached | 404 |
| Detach Bundle | `DELETE /v1/organizations/claude_tag/bundles/{bundle_id}/targets/{target_id}` | Repeated detach | 404 |

The clearest contrast lies in repetition. Sending the same attach twice hands back the Bundle Target that already exists, while sending the same detach twice ends in a 404 on the second call.

Status codes also split by operation. The 400 belongs to attaching, because a group direct message takes no Bundle. Attaching has one more precondition: the channel or workspace must be set up already, since the call never sets a channel up.

Get Bundle Target normally returns one Bundle Target, and its 404 has two stated causes that share the same status. Either `target_id` is the identifier of a Bundle Target owned by a different Bundle than the one in `bundle_id`, or the Bundle Target has been detached.